**Questions and answers: orchestration tools and spending in the Claude Agent SDK**

*Which built-in tools coordinate work rather than touch files?*
There are five orchestration tools. `Agent` spawns subagents, `Skill` invokes a skill, `AskUserQuestion` asks the user something, and the pair `TaskCreate` and `TaskUpdate` tracks tasks.

*Why would `TaskCreate` and `TaskUpdate` be missing from a session?*
Not every model gets the task-tracking tools. On a model that doesn't, Claude Code supplies them only if you opt in.

*Is subagent spending outside the main agent's budget cap?*
No. The cap set by `max_budget_usd` in Python or `maxBudgetUsd` in TypeScript covers subagents, and what they spend is added to the total.

*What happens to subagents when the cap is reached?*
An attempt to spawn another one fails with `Budget limit reached`, and any background subagents that are still running are stopped by Claude Code. Both behaviors need Claude Code v2.1.217 or later.

*Does each new message get its own budget when input is streamed?*
It does not. With streaming input, where further user messages are sent into the same conversation, the total accumulates from one message to the next. After spend reaches `maxBudgetUsd`, each later message in that conversation finishes with a `ResultMessage` whose subtype is `error_max_budget_usd`.

*How does a streamed conversation get a fresh budget?*
A `/clear` starts the budget over.